New on a team that builds a dog-grooming booking app, a developer is told to "go manage our Claude setup" and isn't sure which website that means. The app calls Claude through a Google Cloud project, and the right place depends on the offering.

Claude Models on Google Cloud (Anthropic managed), where Anthropic operates the Claude API, shows up in the Google Cloud console as the option labeled **Anthropic managed**. Its management console is the Claude Console at `platform.claude.com`, which the developer opens from the Google Cloud console.

Claude Models on Google Cloud (Google managed), where Google operates Claude models as part of Agent Platform, shows up as Claude models in Model Garden. Its management console is the Google Cloud console itself.

Both routes start in the Google Cloud console, and only the Anthropic managed route continues on to the Claude Console.